# Questions and Answers on the Finance Plugin's Reconciliation Skill

**Which jobs is the skill written for?**
The reconciliation skill in the finance plugin of Anthropic's anthropics/knowledge-work-plugins repository is meant for bank, general ledger (GL)-to-subledger and intercompany reconciliations, and for identifying and categorizing reconciling items. Its methodology extends to aging analysis and escalation. It does not provide financial advice.

**How are the two sides of a bank reconciliation calculated?**
Under the skill's standard format, the adjusted bank balance starts from the bank statement balance, adds deposits in transit, subtracts outstanding checks, and adds or subtracts bank errors. The adjusted GL balance starts from the ledger balance, adds interest or credits not recorded, subtracts bank fees not recorded, and adds or subtracts GL errors. The difference between the two should be $0.00.

**Why might related entities report different intercompany balances?**
Five common causes are given. One entity may have recorded a transaction that the other has not. Each may have used a different FX rate. An amount may be misclassified between intercompany and third-party. Amounts may be disputed or payments unapplied. Period-end cut-off practices may differ across entities.

**How are the differences grouped once found?**
There are three categories. Category 1, Timing Differences, clears without action. Category 2, Adjustments Required, needs a journal entry. Category 3, Requires Investigation, holds whatever cannot be immediately explained.

**What happens to an item that nobody can explain?**
It goes into Category 3, together with disputed items, aged outstanding items that have not cleared within expected timeframes, and recurring unexplained differences that show up each period. The prescribed action is to investigate the root cause, document findings, and escalate if the item is unresolved.